**Is there a timer on a saved security status?**

Worried that entries might vanish, a developer of warehouse barcode-scanning software takes a screenshot of his organization's security statuses in claude.ai every quarter. He would like to know what actually removes them.

The entries are Security posture attestations, each recording how the organization stands on a security control. Anthropic stores an attestation's fields (such as value, dates and account) and its comment (the written answer) until someone clears the attestation or Anthropic deletes them along with the organization. Attesting again replaces the fields, unless the save is refused.

To remove an entry on purpose, someone clears the attestation on the Security posture page. One exception matters here: if an error occurs while an attestation is being cleared or replaced, its comment might stay stored, so a failed attempt is no proof that the text is gone.